**`claude-opus-4-6[1m]` in Claude Code**

`claude-opus-4-6[1m]` is the selection that gives Claude Opus 4.6 its 1M token context window in Claude Code on paid Claude plans (Pro, Max, Ultra, Team, Enterprise). The context window is how much content the model can take in. A user picks the option with the Claude Code command:

```
/model
```

and then selects `claude-opus-4-6[1m]`. One plan carries an extra condition: on Pro, usage credits must be enabled before this 1M window can be accessed.